**Q: I'm writing a wrapper around the Claude API's organization endpoints and want my types named consistently with Anthropic's. What does fetching a single org member return, and is this part of the beta?**

The return type is `BetaOrganizationUser`. That object comes back from Get User, the call at `GET /v1/organizations/users/{user_id}` that retrieves one member of the organization by user ID. As the type's prefix suggests, the endpoint sits with the beta organization endpoints in the Claude API reference, so label it as beta in your wrapper. For a sense of the object's contents, the example 200 response carries `id`, `added_at`, `email`, `name`, `role` and `type`.